Kwame runs Model Context Protocol (MCP) servers for a logistics firm and wants a place to swap experiences with peers. He has no spec change in mind, and he worries that a formal group would oblige him to ship something.

An MCP Interest Group suits him better than a Working Group. SEP-1302 (created 2025-08-05, Final, kept as a historical record) split the two because requests for gathering spaces showed two different motivations. Some groups formed to collaborate on a deliverable, as `search-tools` did, and these are Working Groups. Others formed around common interests and a wish for a sub-community without specific deliverables yet, as `enterprise` did, and these are Interest Groups.

Kwame's aim matches the `enterprise` pattern. If his peers later agree on a specific solution to build, a Working Group is the structure for that work.